Three outcomes are possible for any property in a Claude API response: it never appeared, it appeared as `null`, or it carried a value. Java code using the Anthropic Java SDK tells the first two apart with `isMissing()` and `isNull()` respectively. In the third case, `asString()` yields an `Optional<String>` that reveals whether a string was sent, with `asNumber()` and `asBoolean()` among the sibling methods. All of these belong to `JsonField` in `com.anthropic.core`.

```java
JsonField<String> id = message._id(); // message is a Message response

boolean absent = id.isMissing();
boolean literalNull = id.isNull();
Optional<String> text = id.asString();
```